**Experienced with other APIs, new to Claude. Isn't a key in an environment variable the standard for a production server?**

On Claude Platform, a key is the fallback. The credential depends on where the code runs. For CI, or for a server that has an identity provider, the method is Workload Identity Federation. For code on your own machine, you sign in with the CLI, Anthropic's `ant` command-line tool. A Developer API key is meant for cases where neither of those works, for example a tool that needs a key. If your production server has an identity provider, use Workload Identity Federation there and save the Developer API key for the leftover cases.